The IT administrator at a regional furniture retailer gets a ticket: the help widget that shoppers should see on the site never appears, even though the developers say their code is in place.

For a Zoom Contact Center web widget that does not load, the troubleshooting guide in the partner-built Zoom plugin (in Anthropic's knowledge-work-plugins repository) names one cause: a Content Security Policy (CSP) or a domain allow-list is blocking script or network access. A CSP is the set of rules, sent in headers, that limits what a page may load, and an allow-list names the domains that are permitted.

The guide's fix covers two places. The administrator updates the site's CSP headers, and also updates the domain allow list entries in the Marketplace, so that the widget's scripts and network requests are no longer blocked.